An install step with no version constraint may pull in the newest Anthropic SDK the next time it runs. For software that calls Claude models numbered 4.6 or lower on Amazon Bedrock, that upgrade brings the default API version `2026-10-21`, unsupported by those models there and able to trigger a 400 error. The remedy has two parts: stay on the SDK version currently in use, and pin that version wherever the SDK gets installed.